Years ago, someone at a wedding-photography marketplace generated an access key for the gallery host, and it has never expired. A developer now wants the marketplace's album-sorting agent on Managed Agents to use that host's tools. The host accepts the old key, and it also offers OAuth sign-in.

OAuth is the better choice here. When you define an `anthropic_beta_vault_credential` with the Anthropic Terraform provider (in beta) and the service supports OAuth, prefer an `mcp_oauth` credential with a refresh token over a long-lived static token.

Two other rules apply to the credential. Its secret arguments are write-only, meaning that Terraform sends them to the API but never stores them in state or plans, and the variables that supply them should be declared with `ephemeral = true`. Its `mcp_server_url` must also be the same URL as the agent's `mcp_servers` entry, because the API matches the two by URL alone.